**Worked Example: Planning for a Cell Type That Can't Be Isolated**

This example applies the Adversity Response Planning skill from Anthropic's Bio-Research plugin to one scenario the skill itself uses: a researcher's cell type can't be isolated. The goal is to enter it in the Adversity Playbook, the skill's three-page output.

*Rating the scenario.* Phase 1, Anticipate Failure Modes, has the researcher list scenarios under technical failures, biological surprises, competition, resource issues and timeline pressures. Each one gets a likelihood and an impact on a Low/Medium/High scale, along with an estimate of whether it would surface early, mid or late. Those ratings fill a row of the Anticipated Crises table on page 1, whose columns are crisis, likelihood, impact, timeline and growth opportunity.

*Asking the two questions.* If the isolation problem rates high on likelihood or on impact, it moves to Phase 2, Upgrade Opportunities. One question concerns fixing the problem while improving the project, going beyond "Get it working". The other concerns which computational, technical or conceptual skill the solution would build.

*Writing the strategy.* Page 2, Upgrade Strategies, holds five entries for each high-priority crisis. The skill's example supplies the first three:

- **The Crisis:** the cell type can't be isolated.
- **Fix Strategy:** develop a new isolation method.
- **Upgrade Strategy:** make the method work for a whole class of cell types.

The researcher completes the other two, Alternative Path (a new direction if the fix doesn't work) and Ensemble Position (how this fits in the family of possible projects).

According to the skill, the result is a better project: a technology paper in addition to the original biology. Page 3 of the playbook, Resilience Rituals, completes the document.